**Q: How does an agent running unattended from a Managed Agents deployment get credentials? Nobody is there to hand them over.**

Point the deployment at vaults, which hold stored credentials. The Claude API's beta `POST /v1/deployments` endpoint takes an optional `vault_ids` array of strings, and the agent can use the credentials in those vaults during the sessions created from that deployment. You can list up to 50 vault IDs.

```json
"vault_ids": ["YOUR_FIRST_VAULT_ID", "YOUR_SECOND_VAULT_ID"]
```

Keep the referenced vaults available. If a scheduled run fails because a vault no longer exists or is archived, the deployment can be auto-paused, with `vault_not_found_error` or `vault_archived_error` reported in its `paused_reason`.